**Getting the newest Claude Code release on an npm installation**

Someone who installed Claude Code with npm and wants the most recent release should rerun the command used for installing it. The obvious-looking alternative, `npm update -g`, is unreliable here: it stays within the semver range set when the package was first installed and can leave an older version in place. The upgrade command to use is `npm install -g @anthropic-ai/claude-code@latest`.